## Getting human approval for risky browser actions

On a site where a model could buy something, send a message or accept terms, a person should approve clicks and the `type`, `key` and `form_input` members. Running scripts (`javascript_exec`) and uploading files (`file_upload`) call for a person's approval on every site. The approval step has limited knowledge: it is given the member name, the input and the URL of the tab, and it cannot tell what effect a click will have. In the Anthropic TypeScript SDK's beta `browser_toolset_20260801`, this gate is the `confirm` option.

```ts
// MyBrowser is your driver; confirm is your (ctx) => boolean approval function
const browser = new MyBrowser(backend, { confirm });
```